**Questions and answers: mid-session events in Claude Code 2.1.319**

*Why does my cloud session ask about something I already allowed?*

The session may have moved to a new worker. In Claude Code 2.1.319, allow rules scoped to the session are dropped at such a move when the session's deny and ask rules can't all be kept. A repeated permission prompt is a possible result.

*I allowed Monitor. Why does its WebSocket watch still prompt me?*

Check for an ask rule that covers every Bash command. As of 2.1.319 the WebSocket watch follows such a rule, and three things no longer skip the prompt under it: an allow on Monitor, bypass mode and auto mode. If the rule on every Bash command is a deny, the watch is refused.

*Do my hooks run if I send a message in the middle of a turn?*

PostToolUse hooks, which follow a tool call, do. Version 2.1.319 changed them to run on tool calls that finish after a new message has interrupted the turn. They get up to 10 seconds to finish.

*What is Claude told when safeguards stop a subagent?*

It is given two options: try again with a narrower prompt, or tell you. Release 2.1.319 put these in place of doing the work itself.